**Checklist: bringing a second Google Cloud project onto Claude**

Use this list when a team with an active subscription to Claude Models on Google Cloud (Anthropic managed) adds another project. The example project is `my-project-id`.

**1. Enable both services.**

```bash
gcloud services enable claude.googleapis.com \
  anthropic-managed-claude.cloudpartnerservices.goog \
  --project=my-project-id
```

Turning on `claude.googleapis.com` also creates a service agent for the project. Its role grants have to stay: if they are removed, the product stops working in this project.

**2. Activate the project's Anthropic organization.** Click **Activate** on the Claude page in the Google Cloud console and complete the setup flow.

**3. Give the application its role.** Roles are granted on the project. `roles/claude.user` covers sending messages, counting tokens, and managing batches, files, skills and Claude Managed Agents resources.

```bash
gcloud projects add-iam-policy-binding my-project-id \
  --member="serviceAccount:my-app@my-project-id.iam.gserviceaccount.com" \
  --role="roles/claude.user"
```

**4. Confirm that someone can reach the Claude Console.** An email address can't be used to sign in to this Anthropic organization. The way in is the **Open Claude Console** button on the Claude page, and Google Cloud IAM decides who gets through. Among the three predefined roles, only `roles/claude.admin` on this project allows it.

**5. Set expectations about the consent screen.** Google might ask the person from step 4 to allow the Claude Console, unless that person signs in with Workforce Identity Federation, in which case the screen doesn't appear. The service account from step 3 is unaffected, because the screen doesn't apply to API and SDK calls made from your own code.